Starting a Zoom meeting as host from an Unreal application that uses the Meeting SDK calls for a host authorization token. A developer gets that token through the Zoom REST API token flow, a different source from the App Credentials page that supplies the SDK key and secret. The Unreal Meeting SDK reference in the partner-built Zoom plugin (anthropics/knowledge-work-plugins) assigns the token to the variable `ZOOM_ZAK`.